Something went wrong in a charity's donor-newsletter builder: a staff member cancelled the image-caption helper, and the copywriter, the layout helper and the coordinator all halted with it. The cancel handler sent a bare `{"type": "user.interrupt"}` event.

In Claude Managed Agents (beta, header `managed-agents-2026-04-01`), a `user.interrupt` without `session_thread_id` interrupts every non-archived thread in the session, including the primary thread. To stop one session thread, the place where a single agent works, the event must name it. In Python:

```python
client.beta.sessions.events.send(
    session.id,
    events=[{"type": "user.interrupt", "session_thread_id": thread.id}],
)
```

The bare form suits a "stop everything" control. One exception applies to sessions with dynamic workflows: there, an interrupt ends no workflow run, and an interrupt that names a run's thread stops nothing.